**Sign-in fails with AADSTS50194, something about multi-tenant. Do I have to convert our app registration to multi-tenant?**

The fix lies in the Claude Desktop configuration instead. While setting up the remote Microsoft 365 connector for Claude Desktop on 3P, the `AADSTS50194` multi-tenant required error means the Tenant ID is missing from the connector's configuration. Add it there.

In the `m365` entry of `managedMcpServers`, the value goes in `tenantId` inside the `oauth` object:

```json
"oauth": {
  "clientId": "APPLICATION_CLIENT_ID_FROM_STEP_2",
  "tenantId": "DIRECTORY_TENANT_ID",
  "scope": "api://07c030f6-5743-41b7-ba00-0a6e85f37c17/access_as_user offline_access"
}
```

Use the Directory (tenant) ID shown under **Overview** in the Microsoft Entra admin center for `tenantId`, and your own app registration's client ID for `clientId`.